Lena manages members and settings for the area that hosts a funeral-home obituary drafting tool. She has added colleagues before, yet she cannot attach the automated account that the tool's batch job should run as.

That account is a service account, and on Claude Platform the Workspace Admin role alone doesn't permit adding one. The person must be an organization admin, or an organization developer who is also a Workspace Admin in that workspace. Lena's organization role is user, so someone who meets one of those conditions has to do it.

The steps are in the Claude Console:

1. Open the Service accounts page at `platform.claude.com/keys/service-accounts`.
2. Select **Add to workspace** in the account's menu, or on the account's own page.
3. Filter the list by workspace to see the accounts that the workspace now has.